Kwame's personal list of approved commands has grown messy. He wants his approval script for Claude Code to sometimes add one rule, sometimes drop one, and occasionally reset the list.

A `PermissionRequest` hook does this through permission update entries, returned in `updatedPermissions` when it allows a request. Three entry types handle rules, and each takes `rules`, `behavior` and `destination`:

- `addRules` adds permission rules, with a `behavior` of `"allow"`, `"deny"` or `"ask"`.
- `replaceRules` replaces all rules of the given `behavior` at the `destination` with the provided `rules`.
- `removeRules` removes matching rules of the given `behavior`.

To reset his allow rules in `.claude/settings.local.json` to a single entry, Kwame returns:

```json
{
  "type": "replaceRules",
  "rules": [{ "toolName": "Bash", "ruleContent": "npm test" }],
  "behavior": "allow",
  "destination": "localSettings"
}
```

Every other allow rule at that destination is replaced, so `addRules` is the choice when existing rules must stay.